The reports that Anthropic's maintenance role reads under `inventory/` and `safeguards-data/inventory/` (it has `s3:GetObject` there and can list both prefixes) are placed in a customer-held Enterprise Frontier Safeguards (EFS) bucket by Amazon S3 itself. The write is accepted only when `aws:SourceAccount` is the account that owns the bucket, `aws:SourceArn` is that bucket, and `s3:x-amz-acl` is `bucket-owner-full-control`. In Anthropic's CloudFormation template, the bucket policy gives this permission to the service principal `s3.amazonaws.com` through the statement `S3DeliversInventoryReports`.